Clicks from an automation engineer's Mac agent seem to land away from their targets, and she suspects the conversion between screenshot positions and real screen positions.

She can check with the tool panel, the page for running tools by hand in Anthropic's computer-use-best-practices quickstart from the claude-quickstarts repository:

```bash
python -m uvicorn dev_ui.tool_panel.server:app --reload
# open http://127.0.0.1:8000
```

Once a screenshot is showing in the result pane, clicking on it does two things. It fills the nearest `coordinate` field with the image-pixel position she clicked, and it displays the corresponding screen-pixel position. With both numbers in view she can judge whether the scaling is right, and the quickstart's README calls this the fastest way to sanity-check coordinate scaling. The panel also flags setup trouble: a red banner appears if the macOS Screen Recording or Accessibility permissions are missing.